The legal-clinic cold-start-interview skill in Anthropic's claude-for-legal repository has Claude read the law school clinic's CLAUDE.md and act on its state. If the file doesn't exist, the interview starts. If it contains `<!-- SETUP PAUSED AT: -->`, Claude greets the user and offers to resume from that point. With `[PLACEHOLDER]` markers but no pause comment, the template was never completed, so Claude offers to start fresh or resume where the placeholders begin. A populated file, with neither placeholders nor pause comment, counts as already configured, and the interview is skipped unless `--redo` is given.